**Q: Am I right that the proposal-builder skill wants the schedule to say what could shift it, rather than only giving dates?**

Correct. In Anthropic's Small Business plugin, the proposal-builder skill's "Timeline" section gives the start window, the duration and what they depend on. The skill says to state what would move the schedule, and its examples are permit approval, equipment lead time and customer access. It attaches a direct warning: "A timeline with no dependencies listed is a promise the owner cannot keep." A start window and a duration on their own do not meet the skill's standard.